Which Claude API version does a request ask for when it comes from the Anthropic TypeScript SDK? It asks for the one tied to the SDK's major version, and the SDK sends it with no work from you, in the `anthropic-version` header. An override for one request is possible through the second argument of the call. Doing so carries a risk: types might be wrong, and the SDK might behave in unexpected or undefined ways.

```typescript
const params: Anthropic.MessageCreateParams = {
  max_tokens: 1024,
  messages: [{ role: "user", content: "Hello, Claude" }],
  model: "claude-opus-5-6"
};
await client.messages.create(params, { headers: { "anthropic-version": "My-Custom-Value" } });
```